The scoring guide for the lead-finder skill in Anthropic's Small Business plugin gives signal the same weight as fit, 40% of the lead score each, and it does so deliberately. Fit measures how closely a company matches the owner's customer profile, while signal measures evidence that something is happening at the company right now. The guide's reasoning is that "a good-fit company with nothing happening is a cold call, and cold calls are what the owner was already doing badly."